**`user` on a Compliance API remote session**

`user` is the owner of a remote session, as returned by the Compliance API's `GET /v1/compliance/apps/sessions/remote` for Cowork sessions in Anthropic-managed cloud environments. It is null when an automated agent owns the session, and at most one of `user` and `agent_id` is set. If the owner is no longer a member of an organization the key may read, the object is still populated, with `email_address` null.

```json
"user": {
  "id": "user_01A0000000000000000000000",
  "email_address": "user@example.com"
}
```